# Glossary: zero data retention terms for the Claude API

**Data handling arrangement.** Anthropic offers three of these for the Claude API: legacy zero data retention (Legacy ZDR), HIPAA readiness, and Enterprise Frontier Safeguards (EFS ZDR).

**Feature eligibility table.** This table in Anthropic's documentation lists which API features each arrangement covers. Coverage is decided feature by feature, so having an arrangement does not by itself tell you whether a particular feature falls under it.

**Legacy ZDR.** Under this arrangement, once the API response has been returned, Anthropic keeps neither the customer's prompts nor the responses at rest. The exception is storage that is needed to comply with law or to combat misuse. The arrangement also affects how applications connect. The Claude API rejects cross-origin (CORS) requests from an organization with ZDR, so a browser cannot call the API directly, and a web application has to send its requests from its own back end.

**EFS ZDR.** This is the zero data retention arrangement under Enterprise Frontier Safeguards, and it is in beta.

**"ZDR" with no qualifier.** During the EFS ZDR rollout, the bare abbreviation means Legacy ZDR everywhere in Anthropic's documentation except the Enterprise Frontier Safeguards guide.

**ZDR-eligible feature.** A feature that can work without storing customer prompts or responses might be eligible for ZDR. The word "might" matters, because the eligibility table gives the actual answer. Other features cannot work without storage. For those, Anthropic designs for the smallest possible retention footprint and keeps only what is technically necessary for the feature to function.